Querying financial data, building board memos and creating dashboards are everyday tasks at Pendo that involve an AI coding tool. The people doing this work belong to the finance and people analytics teams, Chief AI Officer Zain Lakhani said, and they are among the users outside Pendo's engineering group. The tool that these teams at the product analytics company rely on for such tasks is Claude Code.